**SDK calls specific to self-hosting**

Six methods manage an environment in Claude Managed Agents (beta): `create`, `retrieve`, `update`, `list`, `delete` and `archive`. When the environment is self-hosted, a further group becomes relevant in the Python and TypeScript SDKs, containing `poller`, `stats` and `stop`. That group is called Environment Work, and its path on the client is `client.beta.environments.work`.

```typescript
// TypeScript
client.beta.environments.retrieve    // the environment itself
client.beta.environments.work.stats  // Environment Work, self-hosted
```